**Anthropic Go SDK 2.17.0: Managed Agents on Amazon Bedrock**

Version 2.17.0 of the Anthropic Go SDK (anthropic-sdk-go) was released on 2026-12-01. Among its API features, it added support for Claude Managed Agents on Amazon Bedrock. The same release introduced a new error code, `storage_not_ready`. Its third feature concerned tools: the `MaxConcurrentCalls` setting on the session tool runner and the environment worker.